**Q: Can I hand the tools I get from rmcp straight to Claude in my Rust MCP client?**

The Rust client in the Model Context Protocol (MCP) tutorial, version 2026-07-28, converts them first. After listing the server's tools with rmcp's `list_all_tools`, it calls its `convert_tools(&rmcp_tools)` function, which turns them into the form used in model requests. That form is the client's `ToolDefinition` struct, which represents a tool as the Claude Messages API declares it.

At the end of `connect_to_server`, the converted tools and the active session are both saved on the `MCPClient` struct:

```rust
self.tools = convert_tools(&rmcp_tools);
self.session = Some(session);
Ok(())
```

The `tools` field is a `Vec<ToolDefinition>` that starts empty. The `session` field is an `Option` that stays `None` until the connection succeeds.